Calling `interrupt()` in the TypeScript Agent SDK doesn't discard pending user messages. Provided the session's first turn is already underway or past, Claude Code goes on to process them after the interrupt, possibly combining several into a single turn, unless the client cancels them beforehand. Pending here means either waiting in the queue or already pulled from it for the next turn. On Claude Code v2.1.205 or later, the interrupt receipt (`SDKControlInterruptResponse`) gives their UUIDs in `still_queued`.